Sofia, a backend developer, changed a key in her personal Claude Code settings file and saw no difference. She then passed the same key with `--settings` and got the same result.

Her company sets that key centrally. Server-managed settings, delivered from Anthropic's servers on Team and Enterprise plans, and endpoint-managed settings, deployed to devices, both occupy the highest tier of the Claude Code settings hierarchy. A key set there takes precedence over the same key in a user's own settings files or in a `--settings` value, apart from the documented exceptions to managed settings precedence. Sofia's route is to ask an administrator to change it.

Permission allow rules behave differently. The allow rules that Sofia adds merge with the managed ones, unless her administrator locks the list. She can run `/permissions` to view her effective permission rules.